A graduate student named Wen writes analysis scripts for a marine biology lab. He types one-line requests such as "add export" into Claude Code and is disappointed when the result doesn't match what he pictured. A labmate using the same tool gets far better output, and Wen wonders why.

The difference lies in what each of them puts in. Claude Code works best when approached as an effort multiplier: the more context and structure you provide, the better the results. Context means things like the files relevant to the task, which Wen can ask Claude to read and analyze first. Structure means shaping the work, for example by asking for a plan before any code and listing what the feature must do. For his export feature, Wen names the scripts involved, spells out the requirements, gets a plan and then asks for the implementation.